**I assumed Anthropic would phase in a replacement ECDSA key for the transparency log over several weeks. Is that how it goes?**

It happens on a single day, called the switch date. When a new key replaces the ECDSA key of the Access Transparency log (beta), Anthropic does three things on that date:

- It begins signing checkpoints with the new key.
- It publishes the release of `axt-verify`, the verification tool, that carries the new key.
- It reissues each organization's latest checkpoint under the new key.

The reissue covers every organization, including those whose logs have gained no entries, so a quiet log also gets its latest checkpoint under the new key. Advance notice comes through the published key fingerprints table, which announces a planned key at least 30 days before its first signature.